Landing in a new chat after a reload doesn't mean your Claude Code conversation in VS Code was altered. The extension opens a fresh chat when a conversation fails to finish opening two times consecutively, and it leaves that conversation exactly as it was. The notice that reports this contains the words `was not reopened`, and the **Open it anyway** action retries the load.